Everyone at a wedding-planning software company has now updated the Claude app on their phones, and the developer who organized the effort drafts a message: "Done. No search text goes in web addresses anymore." The draft claims too much.

The company is on Claude Enterprise and holds its own encryption key through CMEK (customer-managed encryption keys). Updating Claude for iOS to 1.260916 or later and Claude for Android to 1.261123 or later fixes one thing: chat search terms stay out of the request URL.

Search boxes that look up items such as projects, artifacts, or members by name are a different case. They send what's typed in the request URL, where it might be logged outside the company's key, and the search panel in the mobile apps' side menu is among them. An accurate message says that chat search is fixed and that name lookups still use the URL.